**Which EFS setup path matches which kind of company?**

*I consult for three clients. One resells Claude on Claude Platform, one uses Claude purely in-house, and one serves customers through another platform. Do they all link an "internal organization" to get Enterprise Frontier Safeguards for employees?*

No. That route is meant for companies that offer Enterprise Frontier Safeguards (EFS, in beta) to their own customers and want a separate organization for staff under the same EFS terms.

- **The reseller:** if it offers EFS to customers, it creates or links an internal organization.
- **The in-house client:** with no customers served through Claude, it follows the regular EFS setup on Claude Platform.
- **The client on another platform:** it starts by checking EFS availability for the platform that runs its customers' traffic.